**Downtime minutes that cannot be trusted**

Two timestamp problems cause Claude for Manufacturing to keep a machine stoppage's minutes out of its totals. When a `downtime_events` record has an `ended_at` that precedes its `started_at`, the duration is distrusted: the minutes are left out of all minutes totals and the minutes ranking, the event count still includes the stoppage, and the row notes the exclusion. When the recorded duration is over a minute away from end minus start, both numbers are displayed and the minutes stay excluded until the plant picks the correct one. The data-consolidate skill names these flags `end_before_start` and `duration_mismatch`.